A reworded review prompt can read better without changing what gets caught. For example, swapping the word "important" for a concrete reporting threshold is a hypothesis until it is tested. The way to test it in a code-review harness on Claude Opus 4.8 is to iterate on the prompt against a subset of your evals or test cases and check for gains in recall or F1 score.